Drafting an expense and submitting it for reimbursement are both things a user can ask of Claude when their company's finances are in Light and the Light connector from the Claude marketplace has been connected. Light is a platform for company spend, bills, cards and accounting. The tools shown for the connector include `get_reimbursement_status`, `get_reimbursement_profile` and `get_draft_expenses`.